**We're freezing changes to `acme/api` but still want Claude to look at the code from Slack. What's the update call on our Claude Tag Bundle?**

Move the repository from the write access list to the read-only list, sending both lists in one request. With the Python SDK and the Claude Tag API (beta, Claude Enterprise organizations only):

```python
client = anthropic.Anthropic()

result = client.beta.organization.claude_tag.bundles.repositories.update(
    "capp_011CZkZjLP1cWxj5EtMmdgbq",
    repositories=["acme-labs/*", "acme/web"],
    read_only_repositories=["acme/api", "acme/docs"],
)
```

Keep all other current entries in both lists, since omitted ones are removed. The lists can't overlap, so an `owner/*` wildcard that covers the repository must be replaced as well. For your freeze, note one exception: in any channel where another Bundle grants write access to `acme/api`, Claude can still write to it.